**I assumed "Save report" in Brand Voice discovery only writes to Notion. Is that right?**

Not quite. The "Save report" option in the discover-brand skill of Tribe AI's Brand Voice plugin for Claude Cowork stores the discovery report either to Notion or as a local file, so Notion is one of two destinations. A neighboring option on the same list of next steps, "Expand search", does something different: it searches additional platforms, or searches deeper if coverage is low. Claude is told to offer both after presenting the discovery report, the structured summary of brand materials found across the user's connected platforms.